**Can I manage Claude Code plugin marketplaces with commands rather than clicking through the panel?**

You can list, update, and remove them by command, from either your shell or a session. In the shell:

```bash
claude plugin marketplace list
claude plugin marketplace update <name>
claude plugin marketplace remove <name>
```

Inside a Claude Code session, the equivalents are:

```text
/plugin marketplace list
/plugin marketplace update <name>
/plugin marketplace remove <name>
```

The `list` form shows your marketplaces, `update <name>` updates that marketplace's listing, and `remove <name>` removes the marketplace. One warning about `remove`: taking a marketplace away can also uninstall the plugins you installed from it.